`--skip-profile-grant` is the flag that skips one part of `windows-install`, the Windows setup step of Anthropic Sandbox Runtime (srt). After its elevated step, the install normally makes the installing user's profile readable to sandboxed commands, except for credential stores. It does this as the user who ran it, without elevation, and on a large profile it takes minutes the first time. A grant already made is undone with `srt-win profile forget`. The sandbox works without the grant, but its commands then read nothing in the profile.